**Top-level fields of a Get Slack Workspace response**

Get Slack Workspace (`GET /v1/organizations/claude_tag/slack_workspaces/{id}`), a beta Claude API endpoint for Claude Tag, has an example 200 response with seven top-level fields: `id`, `created_at`, `settings`, `slack`, `sources`, `type` and `updated_at`. The `slack` field is an object containing `workspace_id`, and `type` has the value `"slack_workspace"`. This excerpt shows five of them, with `settings` and `sources` left out:

```json
{
  "id": "id",
  "created_at": "2019-12-27T18:11:19.117Z",
  "slack": {
    "workspace_id": "workspace_id"
  },
  "type": "slack_workspace",
  "updated_at": "2019-12-27T18:11:19.117Z"
}
```